**Upload File on Claude Platform on AWS**

Claude Platform on AWS serves the Upload File endpoint at `https://aws-external-anthropic.$AWS_REGION.api.aws/v1/files`, where `$AWS_REGION` fills in the region. The curl example for this platform is:

```bash
curl https://aws-external-anthropic.$AWS_REGION.api.aws/v1/files \
    -H 'Content-Type: multipart/form-data' \
    -H 'anthropic-version: 2026-10-21' \
    -H "Authorization: Bearer $ANTHROPIC_AWS_API_KEY" \
    -H "anthropic-workspace-id: $ANTHROPIC_AWS_WORKSPACE_ID" \
    -F 'file=@/path/to/file'
```

It authenticates with `$ANTHROPIC_AWS_API_KEY` as a bearer token, passes the workspace through the `anthropic-workspace-id` header, and attaches the file as the form part named `file`.